Anthropic's Compliance API returns retained transcripts, one per session, when you request them, and it accepts the Compliance Access Key that your organization already has. For the content of Cowork and Claude Code sessions, this is the route Anthropic recommends. OpenTelemetry logging, which streams event telemetry to a collector that you operate, is also able to capture prompts and responses, but it is the less preferred option for session content. The session endpoints serve Claude Enterprise data only.